**Q: We call Claude through Vertex from a Go service. A colleague told me that global and US multi-region endpoints both landed in the same SDK release. Is that right?**

No, they came nine months apart. The Anthropic Go SDK (anthropic-sdk-go) added Vertex support for the global region endpoint in version 1.5.0, released on 2025-07-03. The US multi-region endpoint followed in version 1.30.0, released on 2026-04-03.

For your service, this means a version from 1.5.0 up to 1.29.0 has the global region endpoint but predates US multi-region support. To use the US multi-region endpoint on Vertex, move to 1.30.0 or a later release of the Go SDK.